Tomasz maintains an MCP client that connects to both new and old servers. His shortcut treats every `400` as proof of an old server and switches to the handshake, which sometimes misjudges servers that are up to date.

The Model Context Protocol (MCP) Streamable HTTP transport, revision 2026-07-28, describes how to detect a server's era. A client that supports both modern versions, which use per-request metadata, and a legacy version that requires an `initialize` handshake MAY try a modern request first. If `400 Bad Request` comes back, it SHOULD inspect the response body before falling back. The status alone is ambiguous, since modern servers also send `400` for `UnsupportedProtocolVersionError`, for `MissingRequiredClientCapabilityError` and for header-validation failures. Tomasz keeps the modern-first probe and moves the fallback decision to after the body has been parsed.